An immunology graduate student thinks of AI as all or nothing. Either he writes the paper entirely himself, or he hands the whole thing to a chatbot and loses ownership of it. Neither option appeals, so he avoids AI altogether.

The 3-minute lesson "See how scientists are using AI," part of the beta Claude Academy course AI Fluency for Scientists, offers a different picture. In each of four kinds of work (ideas, data gathering, analysis and writing), AI does some of the steps and the scientist still does others. The work passes back and forth between them. The lesson's key takeaway is that the scientist decides which steps go to whom, so the student chooses for himself which parts of his writing to keep and which to hand over.